Priya runs IT for a logistics firm whose cloud accounts are on AWS, and a sister company in the same group uses Google Cloud. She wants Claude Desktop in each company to send its model requests through that company's cloud.

The setting for this is `inferenceProvider`, the Claude Desktop managed configuration key that names the inference provider. Claude Desktop v19.9903.0, released on 2026-12-10, added two values to it:

- `anthropicAws` selects Claude Platform on AWS.
- `anthropicGoogleCloud` selects Claude Models on Google Cloud (Anthropic managed).

Priya sets `anthropicAws` for her firm and `anthropicGoogleCloud` for the sister company, on computers that run v19.9903.0 or later. She noticed a second release on the same date, v19.9903.1, and checked whether it altered anything. That release made no configuration changes.